It took two fresh installation credentials to get a zoo's membership tools connected to Claude, and the second one worked. The developer wants to know what is left to tidy up.

When setup passes with a new token on a Claude Enterprise MCP tunnel, the developer first finishes any install or procedure that setup interrupted. An Owner then goes to **Setup tokens** and revokes each setup token obtained for this install, both of them here, skipping any already revoked. On Helm, any `tunnel-setup` Secret is deleted.

The tunnel's certificate authorities (CAs) need a check as well, and its timing varies. If setup added a CA, or the procedure that led here goes on to serve a new certificate, the check comes after that certificate is served. Otherwise it happens right away. Research preview tunnels are covered on release 3.0.0 or later.